Picture a Claude Opus 5.6 coding agent waiting eight minutes for a build. The prompt cache, which lasts 5 minutes by default, can expire during that wait. Anthropic's tests found a cost reduction of roughly 20–25 percent on tasks with long commands when the cache lived longer, although each write to the longer-lived cache is more expensive. For that reason the choice should follow how long the workload's commands actually run. The longer option is the 1-hour cache duration.